Before a Python program in a Claude RAG (retrieval-augmented generation) system can request embeddings, the numerical representations of text meaning, from Google Cloud's Vertex AI, it needs a client object. The setup in the Claude Academy course on Claude with Vertex AI supplies a project ID, sets the location to `"global"`, and passes `vertexai=True`. These values go to `genai.Client` from the Google GenAI SDK:

```python
from google import genai

client = genai.Client(project="YOUR_PROJECT_ID", location="global", vertexai=True)
```